**Q: Inputs for the `anthropic_beta_workspace` data source?**

The data source in the Anthropic Terraform provider takes two arguments. `workspace_id` is required; it is a String holding the ID of the Workspace to read. `betas` is optional; it is a List of String whose values are sent in the `anthropic-beta` header. Those values are sent in addition to the provider's own `betas`, so the data source's list adds to the provider-level list. Everything else on the data source is read-only. This example sets both arguments, using `efs-2026-10-01`, the value that makes Terraform read the `inference_data_privacy` attribute:

```hcl
data "anthropic_beta_workspace" "example" {
  workspace_id = var.workspace_id
  betas        = ["efs-2026-10-01"]
}
```